**Why a model may keep thinking in Claude Code on a third-party provider**

An adaptive-reasoning model reached through a third-party provider can go on thinking even though extended thinking was disabled in Claude Code's settings. The cause is how Claude Code handles those providers: it doesn't switch thinking off, it leaves the `thinking` parameter out. This applies when a settings file contains the following `alwaysThinkingEnabled` entry, and the same provider limit holds for setting `MAX_THINKING_TOKENS` to `0`.

```json
{
  "alwaysThinkingEnabled": false
}
```